**Q: If I run /signature-request from Anthropic's Legal Productivity Plugin, it checks the contract first and only afterward sorts out who signs and sends it, right?**

Yes, that is the order. The skill, published in anthropics/knowledge-work-plugins, lays out a workflow of four steps:

1. **Accept the document** as an upload, a link or a reference.
2. **Run the pre-signature checklist**, which covers items such as final form, exhibits and entity names.
3. **Configure signing**, gathering the signers, signing order, internal approval and copy recipients.
4. **Route for signature**, either through a connected e-signature tool or with manual signing instructions.

The checklist therefore comes second, ahead of both configuration and routing, and the skill says to verify its items before routing the document for signature.